**Skipping separators when typing a Claude Code slash command**

You don't need to type the punctuation inside a command's name for Claude Code to highlight that command in the `/` menu, the list that filters while you type. From v2.1.236 onward, three separator characters are disregarded during matching: the colon (`:`), the underscore (`_`), and the hyphen (`-`). Entering `/adddir` with no hyphen shows the effect, because the suggestion that Claude Code highlights for those letters is `/add-dir`.